Finding out from code what rate limits apply to a Claude Platform organization and its workspaces is a task for administrators, and since April 24, 2026 it has had a dedicated interface. An admin building an internal report of each workspace's configured limits, for instance, can query those values programmatically through the Rate Limits API.